**Q: If the API strips a thinking block that I sent back, does it still show up in my input token count?**

It does not. In the beta Messages API (`POST /v1/messages`), a block that a binding check removes from the prompt is excluded from `usage.input_tokens`. Such blocks appear as `thinking_dropped` entries in the response's `input_transformations` array.

Blocks that fail a check but stay in the prompt are treated differently. They appear as `thinking_mismatch_allowed` entries, the model sees them, and they do count toward `usage.input_tokens`.

To tell which case applies, send the header `anthropic-beta: thinking-binding-controls-2026-08-01` and read each entry's `type`. Without that header the API can still remove blocks, but it won't report them.